Claude Design shows a product's real components on the artboard, the canvas frame that holds one screen, exactly as they exist in the code. A button or form from the team's own library therefore appears just as it is in the product's code. To change one of these components in the design, the user asks Claude.